**Sanity check on my math for a 20-page PDF**

*Experienced with the Claude API, new to documents. I multiplied 20 pages by 1,500 and got 30,000 input tokens. Is that right?*

That figure covers only the text, and only the low end of it. A PDF page typically uses 1,500–3,000 text tokens, depending on how dense the content is, and its page image adds up to 1,568 visual tokens. For 20 pages, the text comes to roughly 30,000–60,000 tokens and the images to at most 31,360, so the upper estimate is about 91,360. The text range is typical and not guaranteed, so run the actual file through token counting, the feature that estimates costs for a specific PDF, when you need a number for that document.